**How to sanity-check an unfamiliar Claude API credential and count its sessions**

You inherit a script and a credential. You want to know which organization and workspace the credential maps to, and how many Claude Managed Agents sessions it lists.

**1. Make a request and print the response headers.**

```bash
curl -i https://api.anthropic.com/v1/models \
  -H "Authorization: Bearer $TOKEN" \
  -H "anthropic-version: 2026-10-21" \
  -H "content-type: application/json"
```

With a Developer API key scoped to the organization, also send `anthropic-workspace-id` as a request header.

**2. Read three values.** The owner of the credential appears in `anthropic-organization-id`. The workspace it resolved to appears in `anthropic-workspace-id`, for example `wrkspc_01AbCdEfGhJkLmNpQrStUvWx`. Expect that header even if the workspace is the organization's default one. The third value, `request-id`, identifies this single call globally, and support will want it if you ask about the request.

**3. Don't count from one response.** A list endpoint returns a single page in its `data` array. On endpoints with `page` cursors, `limit` caps how many items that page holds, so the length of `data` can fall short of the real total.

**4. Let the SDK page for you.** In Python, given an SDK `client`, iterate over the beta Sessions API:

```python
total = 0
for session in client.beta.sessions.list():
    total += 1
print(total)
```

The loop follows each `next_page` cursor automatically. Go offers the same through `client.Beta.Sessions.ListAutoPaging()`. Both run forward only. To revisit an earlier page, take `prev_page` from a response and pass it as `page` yourself.